**I assumed the abort signal has to be passed when I call `toolRunner()`. My controller gets created later, so do I need to rebuild the runner?**

No. In the Anthropic TypeScript SDK, a `BetaToolRunner` lets you set its abort signal after it exists, or update the signal it already has. Call `setRequestOptions()` on the runner that `anthropic.beta.messages.toolRunner()` returned:

```ts
const controller = new AbortController();
runner.setRequestOptions({ signal: controller.signal });

// later
controller.abort();
```

Passing `{ signal: controller.signal }` as the second argument of `toolRunner()` is one way to supply the `AbortSignal`, and `runner.setRequestOptions()` is the other. The runner hands its signal to API calls and to the `run` methods of your tools.